Anthropic's Marketing plugin has a performance-report skill whose attribution pitfalls include a judgment on self-reported attribution. Attribution determines which marketing touchpoints get credit for a conversion, and the self-reported kind comes from asking "how did you hear about us?" According to the skill, the answers provide useful qualitative color but are unreliable as quantitative data.